Investigating a product problem raises two questions: how big is it, and why did it happen? Analytics answers the first by sizing the problem, and session replay answers the second by showing the cause in recorded user sessions. According to its listing on the Claude marketplace, the connector that gives Claude both of these halves is Fullstory MCP.